A toxicologist has years of cell and animal results on a candidate drug. A colleague drafting the protocol asks which of them belong in it and how they connect to the dose people will receive.

Part C4 of the Drug Background, Nonclinical Studies, answers this in the clinical-trial-protocol skill from Anthropic's healthcare plugin. Claude writes about 40 lines in three groups. Preclinical efficacy covers in vitro studies, animal models and dose-response. Preclinical safety and toxicology covers acute and chronic toxicity, carcinogenicity and genotoxicity, reproductive toxicity, and the NOAEL (no observed adverse effect level).

The third group, translation to humans, makes the connection the colleague asked about: it gives the human equivalent dose calculation and the rationale for the starting dose. The resulting text belongs to a preliminary protocol, and the skill's disclaimers say professional consultation is required.